Anyone who has adjusted a deck or design by hand in Claude should state which parts to keep before asking Claude to rework it. Sweeping changes of that sort, like shortening a presentation with "Cut this to five slides" or applying brand styling with "Restyle this in our design system," are written as messages in the chat. The conversation is the place for changes that affect an entire Claude artifact.